**Getting one researcher's pipeline to a whole organization in Claude**

Suppose a scientist using Claude Science has saved an RNA-seq pipeline as a skill, and the whole organization should have it. Two people are involved. The scientist publishes the skill, and then someone with the Owner role adds it for all members. The same order applies to a plugin, which is a bundle of skills and their connectors. This route exists on Team and Enterprise plans, and an unpublished skill or plugin isn't yet eligible for it.